**Q: Claude Desktop refused a host key, but my dev box's key hasn't changed at all. I go through a bastion server, if that matters. How do I find out what's wrong?**

The bastion can matter. The refused key can belong to a jump host, a machine that sits between your computer and the remote machine, instead of to the dev box itself.

Connect with `ssh` in a terminal on your computer, using PowerShell on Windows, and read which machine `ssh` names in its message about the host key. That named machine is the one whose fingerprint you need to compare. Once `ssh` accepts a key that you have checked, try the connection again in Claude Desktop. If Desktop refuses the key a second time, get Desktop's logs.